**Q: What moments can a hookify rule react to? Only shell commands, or other things as well?**

A rule can react to more than shell commands. The required `event` field in a hookify rule's frontmatter says which hook event triggers the rule, and it takes one of five values:

- `bash`: Bash tool commands
- `file`: the Edit, Write and MultiEdit tools
- `stop`: when the agent wants to stop
- `prompt`: when the user submits a prompt
- `all`: all events

A rule that watches for `rm -rf` would therefore use `event: bash`, while one that watches code being written would use `event: file`. These values come from the writing-hookify-rules skill in Anthropic's hookify plugin.